**Q: My HTTP MCP server's slow tool dies after five minutes in Claude Code, yet the same tool survives over stdio. I never set any timeout!**

You're hitting the idle limit. By default, a call with no response or progress fails after five minutes on HTTP, SSE, WebSocket, and claude.ai connector servers, and after 30 minutes on stdio servers. IDE and SDK in-process servers have no idle limit.

Change it with `CLAUDE_CODE_MCP_TOOL_IDLE_TIMEOUT`, in milliseconds, where `0` means no idle limit:

```bash
CLAUDE_CODE_MCP_TOOL_IDLE_TIMEOUT=0 claude
```

To adjust a single server, set a longer `timeout` in its configuration entry. That server's calls can then stay idle for that long.